**Design note: the joint confirm**

An eval-driven cost-reduction search for a Claude-powered app selects a model, a prompt and an effort level in separate stages. Step 5 tests the three as one configuration.

**Input.** The confirm runs after the prompt climb and after a one-cell re-probe of a cheaper model × effort pairing. When that cell passes at a cost below the incumbent configuration's, it is promoted and the confirm tests it. When it does not, the confirm tests the incumbent.

**Procedure.** Effort is re-sampled around the chosen point at n>=3. This run is declared in advance as the confirm of the full (model, prompt, effort) configuration, and held-out cases are used if any exist.

**Pass criteria.** Three adoption gates are registered before the run fires, and all must pass:

1. *Quality band*: the held-out score stays within a named band of the incumbent.
2. *Cost margin*: the candidate is strictly cheaper beyond a registered margin, at the stated pricing basis.
3. *Mechanism*: the predicted cause of the saving shows up in the measurements, for example fewer tool calls after an edit meant to remove duplicate lookups.

**Rationale.** The prompt won its place at the earlier effort point, and how prompt and effort interact directly is unmeasured. If effort has since been lowered, a prompt developed under rich thinking might not keep its score. Testing the combination covers that risk.

**Reporting.** The confirm's result is the number to publish. Per-round selection scores are not the headline, because sequential selections, each made on the data that chose it, overstate the combined win.